# Finalizing an accepted simulation in the Clinical Trial Forecast skill

Clinical Trial Forecast is a skill in Anthropic's `anthropics/life-sciences` GitHub repository that estimates the probability that a registered clinical trial meets its goal. One of its prompts, `clinical-trial-forecast/prompts/sim_finalize.md`, covers the work that follows the acceptance of the Monte Carlo simulation. It casts Claude as a quantitative scientist whose job is to write the publication-grade description of that simulation for the report. The description has four parts: each stage of the architecture with its mathematics, each parameter with the evidence that anchors it, the standard forecast figures and the summary statistics.

The workspace is narrow. Claude works in a sandboxed directory that contains `simulate.py`, `params.json`, `results.json`, `sim_report.md`, `run_log.txt`, `brief.md` and `figures/`. Its tools are Bash (python3 with numpy, scipy, pandas and matplotlib), Read, Write, Edit, Glob and Grep. There is no network, and nothing outside the directory is accessible.

Describing the model does not extend to altering it. The accepted `simulate.py` and `params.json` are frozen, and the prompt tells Claude to edit neither. When per-simulation records beyond those already saved are needed, Claude writes a separate script, `finalize.py`, which imports or re-runs the model with the same seed and the same `n_sims`, the number of simulations.

The figures are eight matplotlib PNG files at 150 dpi, saved in `figures/`: `effect_waterfall.png`, `anchor_convergence.png`, `pos_sensitivity_curve.png`, `winners_curse.png`, `tornado.png`, `pts_vs_n.png`, `endpoint_binding.png` and `epistemic_decomposition.png`. Every title states the takeaway, the axes carry units, and a one-sentence caption for each file goes into `figures/captions.json`. Figures from earlier work are kept if they are still correct.